A data engineer is writing code that pulls meeting summaries out of Zoom search results. She found an older sample response in a colleague's notes and is about to copy its keys into her code.

The zoom-mcp skill in the Zoom plugin for Claude (anthropics/knowledge-work-plugins) advises against that. Its guidance on parsers, the code that reads fields out of a response, appears alongside its description of `search_meetings`, the semantic search tool on the Zoom MCP server that Zoom hosts over the Model Context Protocol. The instruction reads: "When writing parsers, validate the live response shape from the server rather than relying on older example field names." She calls `search_meetings` against the server, inspects the structure that comes back, and checks her parser against it. Both useful result families, recap-oriented and recording-oriented, get the same inspection.